**`url_sources.client_tool_results`**

`client_tool_results`, inside `url_sources` on the Managed Agents `web_fetch` override, sets which custom tools' results contribute URLs that may be fetched. It accepts "all" (the default), "none", or an `only` or `except` list. Every name in a list must be a custom tool in the same `tools` array. The strings "all" and "none" are shorthand for `{"type": "all"}` and `{"type": "none"}`. The setting belongs to the Claude API's beta Create Agent endpoint (`POST /v1/agents`, `anthropic-beta: managed-agents-2026-04-01`).

```json
{"name": "web_fetch", "url_sources": {"client_tool_results": "all"}}
```